A music producer who codes on the side is writing a sample-library manager that runs on the user's laptop. She wants people to log in with their Claude accounts, but she has no web server to catch the browser when approval finishes, and she is pricing a small hosted relay just for that step.

She can drop the relay. With signing in with Claude, a desktop or CLI app can receive the callback on the user's own machine. She registers a redirect URI (the address the browser returns to) on `localhost`, `127.0.0.1`, or `[::1]`, and the app listens there. The option doesn't depend on how the app is registered: both client types can use it, public clients included.

Signing in with Claude is a Beta Service, so endpoints, parameters, and behavior can change during the beta.